**Q: Any URL that's already in the conversation is fair game for web fetch, correct? Even one with a password or key embedded in it?**

Not quite. Besides requiring that a URL has previously appeared in the conversation, Claude's web fetch tool applies a credential check. It cannot fetch a URL that appears to contain a credential, such as an API key or a password, unless that credential appears in the system prompt or in the text of a user message.

A link with an embedded key that showed up only in a web search result, a fetched page or a client-side tool result therefore can't be fetched. The check exists to minimize data exfiltration risk, and some residual risk remains even with it.